**Could my database column be breaking Claude's thinking blocks?**

*We persist Claude API conversations in SQL. Reloaded ones fail, fresh ones don't. The signature column has a length cap, if that matters.*

```text
messages.{i}.content.{j}: Invalid `signature` in `thinking` block
```

It matters. This 400 `invalid_request_error` appears when the `signature` on a thinking block was cut short, changed, or sent empty, and a capped column can cut it short. Store the whole signature without altering it.

Check your streaming path as well. If you stream responses, build the message with the SDK's helper so that the `signature_delta` event is kept. Code that ignores that event doesn't capture the signature, whatever the column size.